Salesforce in Claude is a plugin built with Salesforce and announced in beta on September 15, 2026. It brings three kinds of Salesforce information into Claude: a seller's accounts, opportunities, and pipeline. This happens under the seller's existing Salesforce permissions, so the access a seller already holds in Salesforce is the access that applies when the plugin is used in Claude.